A consultancy sells the same onboarding package to every client: a build job that hands each client's support team a set of Claude skills in Slack. The lead engineer is estimating the rollout for twelve companies and assumes one script works for all of them.

The job would update a Claude Tag Bundle's plugins. A Bundle gives Claude tools in the Slack channels and workspaces it's attached to, and it loads plugins containing skills, hooks, and MCP servers. Giving a team a plugin from a pipeline is an intended use of the beta Claude Tag API.

The estimate needs two checks per client. First, the API is available to Claude Enterprise organizations only. Second, not every organization can add plugins. Organizations with restricted changes, such as those storing data outside the US, can be unable to. The engineer should confirm each client's situation before promising an automated delivery.